A maker of restaurant menu-planning software runs its Claude integration on the Claude API. New customers buy through different clouds, and the team wonders whether the model's reasoning step will need a separate implementation for each one.

Thinking, configured through the `thinking` field of a Messages API request, is stable on all of these platforms: the Claude API, Amazon Bedrock, Amazon Bedrock (bedrock-runtime), Claude Platform on AWS, Claude Models on Google Cloud (both Anthropic managed and Google managed), and Microsoft Foundry. It is also eligible for ZDR (zero data retention), with restrictions that apply to Covered Models.

The accepted `thinking` types do vary by model. Claude Opus 5.6, for example, accepts `"adaptive"` and returns a 400 error for `"disabled"` and `"enabled"`.